**Matching a credential to a provider value**

Each kind of credential that a self-hosted Claude Managed Agents server can use for model calls belongs to one provider value. An AWS credential goes with `bedrock` (Amazon Bedrock). Google Application Default Credentials go with `vertex`, meaning Claude Models on Google Cloud (Google managed). Microsoft Entra ID or a Foundry API key goes with `foundry` (Microsoft Foundry). A key or token accepted by a model gateway that you operate goes with `gateway`. `ANTHROPIC_API_KEY` goes with the default, `anthropic`, which calls the Claude API. The chosen value is written in `inference.provider`.